**Q: I've been assuming ToolUniverse's 600+ tools are all just datasets that a model can look things up in. Is that right?**

No, datasets are only one of four kinds of resource. According to its Claude marketplace listing, ToolUniverse integrates more than 600 machine learning models, datasets, APIs, and scientific packages. Looking things up is also only one of the purposes: the listing names data analysis, knowledge retrieval, and experimental design as the work these resources support. The listing also says that ToolUniverse standardizes how large language models (LLMs) interact with tools, so it describes a common way for a model to use these resources as well as the collection itself.